**I'm setting up one shared environment for our Claude Code cloud sessions and want to control which domains it can reach. Do the domains under "Allow network egress" carry over?**

To limit a shared environment's domains, an Owner on a Team or Enterprise plan adds or edits it at **Organization settings > Cloud environments**, selects **Limited** network access, and lists the allowed domains.

Whether that is the right procedure depends on one condition. If your organization has the unified HIPAA configuration applied, shared environments don't get the domains you allowed under **Allow network egress**. In that case the domains have to be allowed for the shared environment through a separate procedure, called Allow a domain in a shared environment, so don't count on the egress list carrying over.